**Got `mcp_connection_failed_error` from a session that uses a `wag` credential. Should I go re-register my issuer?**

That error type doesn't point at a refusal. When a Claude Managed Agents session with a workload authorization grant credential (beta) fails while connecting to an MCP server, its `session.error` event carries one of two types:

- `mcp_connection_failed_error`: the token endpoint, where Anthropic exchanges the signed grant for an access token, was unavailable.
- `mcp_authentication_failed_error`: the grant or the token was refused.

Yours is the first case, so look at the availability of the token endpoint, then send the session another message to retry. In both cases the turn continues without the server's tools.